With limited time and a long wish list, a chief technology officer drafting a 2026 roadmap needs to decide which AI coding efforts come first. Anthropic named four areas demanding immediate attention in its January 21, 2026 article "Eight trends defining how software gets built in 2026." The first is mastering multi-agent coordination, meaning several AI agents working together. The second is scaling human-agent oversight through AI-automated review. The third is extending agentic coding, in which AI agents write code, beyond engineering teams. The fourth is embedding security architecture from the earliest stages. Anthropic addressed this list to organizations planning their 2026 priorities. The officer can check the draft roadmap against each of the four areas, treating them as Anthropic's recommendations.